**Creator campaigns and affiliate programs in Hermoso Creators & Affiliates, compared**

The Claude marketplace listing for the Hermoso Creators & Affiliates plugin describes two different ways for a brand to pay people who promote it. They differ mainly in what triggers the payment.

| | Creator campaign | Affiliate program |
|---|---|---|
| What is paid for | Posts | Sales |
| Form of payment | Per 1,000 verified views, per approved post, or from a pool | Commission |
| Who is paid | Creators | Approved affiliates |

In a creator campaign, the post is the unit of work. According to the listing, the money follows one of three models: a rate for every 1,000 verified views, an amount for each post that is approved, or payment out of a pool.

An affiliate program ties payment to purchases instead. The listing says that anyone can apply through a public page, and that every affiliate who is approved receives two things, a code and a tracked link.

Commission can also continue past the first sale. Under an affiliate program, the listing says, commission can keep paying on a customer's later payments for up to 60 months. That figure is an upper limit, and it is stated for affiliate commission rather than for creator campaign payouts.